Tokens billed at different prices should land in different rows before Claude API cost is divided by usage. With Anthropic's Usage and Cost Analytics API, that means grouping the cost read and the usage read the same way:

```
GET /v1/organizations/analytics/cost?group_by[]=model&group_by[]=service_tier
GET /v1/organizations/analytics/usage?group_by[]=model&group_by[]=service_tier
```

The example shows only this shared grouping, by `model` and `service_tier`; each read also covers the same date range. Where prices also vary with the context window, the speed or the inference geography, extend both reads with `context_window`, `speed` or `inference_geo`.